**`input_tokens` with and without prompt caching**

The `input_tokens` usage field did not include cached tokens in the Claude Cookbook prompt caching tutorial (August 14, 2024, `claude-sonnet-4-5`). The non-cached Claude API call, which sent Pride and Prejudice plus a short question, reported 187,363 `input_tokens`. The call that created the cache reported just 16 `input_tokens`, alongside 187,347 `cache_creation_input_tokens`, the field that counts tokens written to the cache.